**House rules for request-building code that calls the Claude API**

These rules apply to any module of ours that assembles a multi-turn Claude API request. They protect prompt caching, which lets a call reuse the unchanged start of the prompt (the prefix) and begin answering sooner.

**Rule 1: design the cache layout before writing it.** Do not scatter `cache_control` markers by instinct. Put static content first and whatever varies after it. Rearranging an existing prompt into that order changes what the model reads, so attach eval results to the change.

**Rule 2: fix the configuration for the life of a conversation.** Switching the model, altering `tools` or changing a request setting can each restart the cache. Edits to `system` or `tools`, such as trimming a prompt, are made between conversations.

**Rule 3: append, and leave sent content alone.** An edit to anything already sent can restart the cache as well.

**Rule 4: flag code that edits history.** Under preserved thinking the API checks some history edits, so a module that rewrites past turns is a candidate for a preserved-thinking migration. Look up which edits are checked and name the ones the module makes.

**Rule 5: treat `thread` as a reviewed change.** A message thread, requested through the `thread` field, lets calls after the first send only new messages. Use the documented request shapes and never an improvised one. The review covers the fields a thread holds fixed, the features it does not support, its errors and whether to use the SDK helper. The application's owner decides whether the thread's retention is acceptable before the change merges.